A read-only dashboard for a Claude Enterprise organization may show every open request for a higher spend limit and then let an admin refresh one of them. An Enterprise Admin API key with `read:spend_limits` is sufficient for both views. In Python, the open requests come from iterating over `client.beta.organization.spend_limits.increase_requests.list(status=["pending"], limit=50)`. The single request comes from the beta SDK's `.retrieve` method, which maps to `GET /v1/organizations/spend_limit_increase_requests/{id}` in the Spend Limits API.

```python
client = anthropic.Anthropic()

increase_request = client.beta.organization.spend_limits.increase_requests.retrieve(
    "slir_01AbCdEfGhIjKlMnOpQrSt"
)

print(f"id: {increase_request.id}")
print(f"status: {increase_request.status}")
```